**Two experimental features at once in Rust, Java or Go**

A developer who needs a pair of Claude API betas active on the same request writes it differently in each of these SDKs. In Rust, both names fit in a single call, `.betas(["feature1", "feature2"])`. In Java, the names are added one after another with `.addBeta("feature1").addBeta("feature2")`. In Go, the `Betas` field holds a slice whose element type is `anthropic.AnthropicBeta`, written `Betas: []anthropic.AnthropicBeta{"feature1", "feature2"}`. The strings `feature1` and `feature2` are placeholders for the exact names that each feature's documentation gives.